**Why bother with three Claude API calls to polish a product description when one prompt could say "write it, check it, fix it"?**

The separate calls give you places to step in. What you're describing is self-correction, the most common form of prompt chaining (splitting a task into sequential API calls). It has three steps:

1. Claude generates a draft.
2. Claude reviews that draft against your criteria.
3. Claude refines the draft based on the review.

Since each step is its own API call, you can log the result, evaluate it, or branch at any point, for example by skipping the refinement when the review finds nothing to change. If you don't need to inspect intermediate outputs or enforce that structure, a single request may be enough.